A direct answer can be ruled out in two ways when Claude Opus 5 has tools available through the Claude API. If the application already knows which tool must run, it names that tool using the `tool_choice` type `tool`. If some tool must run but the model should decide which, the type is `any`. Neither works alongside manual extended thinking, and neither works on models that refuse forced tool use: Claude Opus 5.6 and 5.5, Sonnet 5.6 and 5.5, Fable 5.2 and 5.1, and Mythos 5.2 and 5.1.